**Q: The sensitivity tables that come out of Anthropic's dcf-model skill are Excel Data Tables, aren't they? That's how I'd build them by hand.**

They are not. The dcf-model skill in the anthropics/financial-services repository tells Claude not to use Excel's Data Table feature, because it requires manual intervention and cannot be automated via openpyxl, the Python library the skill uses when generating a standalone .xlsx file. The tables are simple grids in which Claude writes regular formulas, each one recalculating the implied share price for a combination of assumptions. The skill also requires that the sensitivity tables work immediately when the model is opened, with no manual steps from the user.